**I'm planning to store the Zoom OAuth token in my CRM's browser code so the front end can call Zoom directly. Does that fit the Zoom plugin's Zoom Phone design?**

It does not. In the Zoom Phone architecture from the phone skill of the Zoom plugin, a partner-built Claude plugin in Anthropic's knowledge-work-plugins repository, the link between the CRM web app and the backend API layer is labeled "OAuth token on server only". The CRM web app, which bridges events and keeps UI state, connects to a backend API layer, and the token stays on the server side. In that layout it is the backend, not the browser, that sits in front of the Zoom Phone REST APIs.